A parent tells an application built on Claude Haiku 4.5 that the doctor prescribed their child's medicine, then asks Claude to figure out the dose from the child's weight or the product's label. Claude can be instructed to do neither, leaving the prescription label as the authority and the pharmacist as the person to ask. Dosing charts that come from somewhere besides the product's label are also off limits as a basis for a dose. Both restrictions are written into the `<medical_guidance>` medication dosing block for the Claude Haiku 4.5 system prompt.